Before you approve a plan in Claude Code's plan mode and clear the conversation, the approval menu can tell you two things: which permission mode the session carries on in, and how much context went to planning. Both appear in the rest of the label of the option that starts with **Yes, clear context and …**. If your menu has no such option, the Boolean setting that controls it is `false`, its default value. Writing `"showClearContextOnPlanAccept": true` in any settings file makes the option and its label details appear.